Matching smart answers, searching Klue content and reporting a data gap are the actions named by three tools available through Claude. In that order, the tools are `klue-answers_match-smart-answers`, `klue-content_search_klue_content` and `klue-content_report_data_gap`. They sit alongside separate tools for cards, battlecards, win-loss transcripts and reports, and deals in the tool list of Klue, the competitive intelligence connector in the Claude marketplace.